**One of my machines runs an older Claude Code build. If Claude says a message to my other session was sent, can I take it as delivered?**

Not on older versions, in two cases. Before v2.1.235, Claude Code reported an oversized cross-session message as sent, while the receiving session dropped it unread. Before v2.1.236, the same thing happened to sends in a rapid burst that exceeded the recipient's rate limit.

From those versions on, Claude Code refuses the send and says so in the sending session's tool result. An oversized message produces `Message too large for cross-session delivery`, and an excessive burst produces `Too many messages to this session just now`. In both cases the receiving session gets nothing from the refused send.